The audit checklist in Anthropic's eval-audit-and-sweep skill contains a check titled "Grades outcomes, not paths." Claude reads the eval's grader, the code or judge that scores model outputs, to see whether it rewards reaching the right answer or taking a particular route. According to the checklist, a grader requiring an exact tool-call sequence, a specific phrasing or a particular intermediate step will fail a model that solved the problem in a different but valid way. It prefers checking that the answer is correct and appropriately grounded without dictating the full trajectory.